**Organization-level controls and unreachable sites**

Organization-level controls in Claude in Chrome let Team and Enterprise admins restrict site access through allowlists (approved sites only) and blocklists (specific sites barred regardless of user permissions). These controls can explain why a member is unable to access a site with Claude: the organization may have restricted it. A member in that situation should contact their admin for more information.